Only one program at a regional bus operator should be able to call the Claude API: an App Engine backend that rewrites service alerts in plain language. Its developer needs to name that single Google identity in a way nothing else can satisfy.

Workload Identity Federation (WIF) does this through a federation rule, which lists the claims a Google-signed identity token must carry before Anthropic issues an access token. The `sub` claim should be matched exactly, with the service account's complete numeric unique ID in `claims.sub`:

```json
"match": {
  "audience": "https://api.anthropic.com",
  "claims": {
    "sub": "104892101234567890123",
    "email": "inference-worker@my-project.iam.gserviceaccount.com"
  }
}
```

Google never reuses that number, so the rule stays protected if the account is deleted and a new one is later created with the same email. Never use `subject_prefix` for Google tokens: the ID has no stable prefix, and a trailing `*` matches arbitrary service accounts across every Google Cloud project.